A team running a research assistant on Claude Managed Agents has two requests: tighten the assistant's system prompt, and add something that writes release notes. The first leaves the assistant doing the same job, so it is an update to the existing agent through `POST /v1/agents/{id}`. The second has its own purpose and persona, so it becomes a separate agent through `POST /v1/agents`. The rule of thumb separating the cases is the agent's `name`: if the changed configuration would keep the same `name`, update it.